Required-but-nullable properties protect against lost values in structured outputs on Claude Mythos Preview and models at version 5.5 or lower, where Claude can skip an optional property. List every property in `required`, and allow `null` wherever the input might have nothing:

```json
{
  "type": "object",
  "properties": {
    "notes": { "type": ["string", "null"] },
    "name": { "type": "string" }
  },
  "required": ["notes", "name"],
  "additionalProperties": false
}
```

Each property that allows `null` uses one of the 16 parameters with union types permitted per request. Any properties that stay optional belong after the required ones.